The `attestation` field on a control in Security posture results from Claude Platform's Compliance API holds an object recording an attestation made for that control, or `null`. The object appears even while the attestation is not in effect, for example with `state` set to `review_due`. The field is `null` whenever `status` is `descriptive`, `not_applicable`, or `not_evaluated`, and in some further cases. A `null` is therefore not proof that nobody attested.